Workspace scope and account role are the two things to check when choosing a key for reading a Claude Console IP allowlist. The right key has no workspace scope, and its linked account holds the admin role. This guidance covers the personal key and the service account key, two of the credentials that the Admin API's beta IP allowlist feature accepts for reads. Developers on an individual Claude Console account need to set up an organization ahead of all this.